Knowledge-synthesis, one of the skills in Anthropic's enterprise-search plugin, adjusts how much freshness counts according to the kind of question asked. Freshness here means how recent a search result is, and it is one input to the confidence Claude assigns. For status queries, the skill tells Claude to weight freshness heavily. For policy or factual queries, it says that freshness matters less.